# How to refresh or remove a plugin marketplace in claude.ai

A marketplace is a source you install Claude plugins from. This guide covers keeping one current and removing one you no longer want.

## Keep its plugins current

Plugins installed from a marketplace or from Anthropic's directory update from their source. Once a new version has synced, it reaches your account automatically, and there is nothing to accept.

- To pull the latest from a marketplace you added, select **Check for updates**.
- If you added the marketplace yourself from github.com, you can also turn on **Sync automatically**.
- Marketplaces that your organization syncs have a setting of their own.
- Claude Code's own marketplaces use a separate auto-update setting.

Claude Science plugins have one caveat. When an update adds a website, the update still arrives, but that site may not work until it's allowed.

## Remove the marketplace

Removing a marketplace you added uninstalls the plugins you installed from it, so check what you rely on first. You can't remove one whose menu says **Managed by your administrator**. For any other marketplace:

1. Go to the plugins page at claude.ai/customize/plugins.
2. Select **Add**, then **Manage marketplaces**.
3. Open the menu beside the marketplace and select **Remove**.
4. Read the **Remove marketplace?** dialog, which names any plugins that will be uninstalled with it.
5. Select **Remove** in the dialog to confirm.

## Undo a removal

Getting a marketplace back takes two steps. Add the marketplace again, and then add the plugins you want from it.